**Running parallel Claude Code agents: before and with agent view**

Agent view, which Anthropic introduced on May 11, 2026, changes how a developer keeps track of several Claude Code agents running side by side. The table sets Anthropic's description of the earlier situation against what the feature provides.

| | Earlier, as Anthropic describes it | With agent view |
|---|---|---|
| Where sessions are | Multiple terminal tabs and a tmux grid | One list in the CLI |
| Knowing what comes next | An overloaded mental ledger of what to tackle | A glance shows which agents are waiting on you, still working, or done |

Under agent view, a developer kicks off agents, moves them to the background, and jumps in only when Claude needs them. Information about each agent sits on its row, which gives the session, its need for input (if any), the contents of its last response, and the time of the user's last interaction.

Two commands put work into the background. For a session that already exists, this adds it to agent view:

```
/bg
```

For a new task that should skip the foreground entirely, this launches a fresh session:

```
claude --bg [task]
```

Anthropic reported that early users applied agent view to scale up their number of concurrent sessions. They sent out several ideas at once, optionally attaching a skill to each, and returned to pull requests ready for review.